**Q: What does the competitive-brief skill record when it breaks down a rival's value proposition?**

Four things per competitor. The Value Proposition Comparison framework in the competitive-brief skill, from the marketing plugin in Anthropic's knowledge-work-plugins repository, documents these:

- **Promise** is what the competitor promises the customer will achieve.
- **Evidence** is how they prove the promise, such as data, testimonials or demos.
- **Mechanism** is how their product delivers on the promise, the "how it works."
- **Uniqueness** is what they claim only they can do.

Uniqueness records the competitor's own claim of exclusivity. The framework is one of the skill's messaging comparison frameworks, alongside Narrative Analysis and Messaging Strengths and Vulnerabilities.